**How to claim the monthly API credits on a Claude Max, Ultra, or Team plan**

Since Anthropic's changelog announcement of October 7, 2026, the Max, Ultra, and Team plans have included API credits each month for the Claude Platform. With them, subscribers are able to run their own apps and agents there with no payment method added. The credits have to be claimed, and claiming them means linking a Claude Console organization.

1. **Identify the plan.** The place to link depends on whether the subscription is Max, Ultra, or Team.
2. **Open the matching billing page.** Max and Ultra subscribers go to Settings > Billing. On Team, the page is Organization settings > Billing.
3. **Link a Claude Console organization.** This is the step that claims the credits on all three plans.
4. **On Team, work out the amount to expect.** Every Standard seat contributes $20 and every Premium seat contributes $100. Those contributions are pooled into one shared amount, which cannot exceed $500 a month.
5. **Use the credits.** They go toward running your own apps and agents on the Claude Platform.

One note on timing applies to the launch: when Anthropic announced the credits on October 7, 2026, it said they would reach accounts over a few days.